**Stopping the "How is Claude doing this session?" prompt in Claude Code**

Switching providers does not remove the session rating prompt from Claude Code. This session quality survey is enabled by default whether requests go to Amazon Bedrock, Microsoft Foundry, Claude Platform on AWS, Google Cloud's Agent Platform or the Claude API. The survey has its own opt-out, an environment variable set to 1:

```bash
CLAUDE_CODE_DISABLE_FEEDBACK_SURVEY=1
```

The broader `CLAUDE_CODE_DISABLE_NONESSENTIAL_TRAFFIC` variable, which covers all non-essential traffic, also opts out of surveys.